Midway through a Zoom Phone project, a contractor for a hotel chain finds that the job has spread. It now involves access tokens, account lookups and verifying incoming events, and the reservations team turns out to use Zoom's Contact Center too.

The `build-zoom-phone-integration` skill in the partner-built Zoom plugin (Anthropic's knowledge-work-plugins repository) chains to other skills in the same plugin for these topics. OAuth setup and token lifecycle go to the oauth skill at `../oauth/SKILL.md`. Phone and account resources via REST go to `../rest-api/SKILL.md`. Event delivery and signature validation go to `../webhooks/SKILL.md`. The Contact Center blended journey goes to `../contact-center/SKILL.md`, and the skill's routing guardrail says to chain with that skill when the user mixes Zoom Phone and Contact Center, as the reservations team's setup does.